Marisol runs the accounts side of a small furniture importer. Every week she asks her email assistant the same kinds of things: chase this vendor, nudge that customer, forward these shipping notices. She wants the assistant to stop describing what she could do and give her a button that does it.

The email-agent demo in the anthropics/claude-agent-sdk-demos repository has a design for this in its Actions Specification (v2). An Action is a highly specific, executable operation that a user triggers with one click in the chat interface. Actions are deeply personalized: they are built around the user's actual workflow, vendors, customers and business processes. For Marisol, that means the buttons in her chat would name her own suppliers and follow her own routines, and clicking one would carry out the operation.